"Consider cultural context" is the third multilingual best practice for developers on Claude Platform. It reflects the fact that effective communication often calls for cultural and regional awareness beyond pure translation. These language-specific practices work alongside broader advice: Anthropic's general prompt engineering guidance applies to multilingual prompts for Claude as well and can improve output quality further.